A successful reply can come from a model running on its own defaults instead of the options that the developer chose. On the Claude Messages API, this happens after the requested model refuses and a second model takes the request but lacks the effort level, thinking type or fast mode that was asked for. No error reports the difference. The behavior belongs to server-side fallback, the beta feature controlled by the `fallbacks` field.